**Do I have to write my own pagination loop to walk through lots of files with the Anthropic Go SDK?**

No. `client.Beta.Files.ListAutoPaging` hands back an iterator that paginates automatically. Call `Next()` as the loop condition and `Current()` to read each file. The call itself returns only the iterator, so errors are read from `Err()` once the loop finishes.

Each file exposes `ID`, `Filename` and `Downloadable`. This example prints them for one Claude Managed Agents session, with the managed-agents beta set:

```go
files := client.Beta.Files.ListAutoPaging(ctx, anthropic.BetaFileListParams{
    ScopeID: anthropic.String(session.ID),
    Betas:   []anthropic.AnthropicBeta{anthropic.AnthropicBetaManagedAgents2026_04_01},
})
for files.Next() {
    f := files.Current()
    fmt.Println(f.ID, f.Filename, f.Downloadable)
}
if err := files.Err(); err != nil {
    panic(err)
}
```